Claude Haiku 4.5 chats remained in users' accounts after October 29, 2026, when Anthropic removed Haiku 4.5 from the model selector in chat, Claude Cowork, and Claude Design on the Free, Pro, and Max plans. Nothing was deleted. Continuing one of these chats after that date gets responses from Claude Haiku 5.5.